Enterprise Frontier Safeguards (EFS), an Anthropic feature in beta, sorts the data that can land in a customer-owned bucket into three categories. The first is Sealed Safety Data, which holds encrypted prompts, responses, and model reasoning. The second is Transcripts, readable copies of prompts and responses. The third is Safety Correspondence, covering Safety Cases, Safety Notices, and your Safety Case Responses. Each category has its own set of readers and its own outcome when Anthropic can't write to the bucket.